**Questions and answers on the bio-research plugin's risk assessment skill**

*How does a session begin?*
Risk Assessment and Assumption Analysis is Skill 2 of the scientific-problem-selection skill in Anthropic's bio-research plugin. It directs Claude to open with Phase 1, asking what worries the user most about the project, what timeline the user expects, and for the project summary produced in Skill 1.

*What does a red-flag project look like?*
Risk is scored from 1 (very likely) to 5 (very unlikely). In the skill's single-cell RNA-seq example on enteroendocrine cells, two assumptions score 5. Experimental validation of new cell types is listed at 24 months, and a biologically relevant knockout phenotype at 30 months. Having two risk-5 assumptions at 24+ months is marked as a red flag.

*Can a score below 5 still be a problem?*
Yes. In the example of a bacterial therapy for chronic kidney disease, the assumption that the key uremic toxins behind the effects can be determined scores 4 with an unknown timeline. The skill flags it as a critical assumption whose path to resolution is unclear.

*Are risk scores permanent?*
No. Technical assumptions, those about what a method can do, may improve as methods advance, and the skill advises building that possibility into planning.

*Is it useful to assess more than one project?*
The skill says so: evaluating multiple projects in parallel allows their risk profiles to be compared and better choices to be made.

*What is the "Ostrich Pattern"?*
It is the skill's name for dodging the scary experiment, a tendency it describes as human nature but also as a critical failure mode.